An improved type definition in the `anthropic` gem does not count as a breaking change. This applies to the definitions that play no part at runtime, which are the `*.rbs` and `*.rbi` files shipped with the Anthropic Ruby SDK for the Claude API. The rule sits alongside the package's versioning scheme, which follows the conventions of semantic versioning, known as SemVer.